Enterprise Frontier Safeguards is one route to keeping zero data retention when a Claude model on the Claude API requires 30-day data retention, and it is open only to organizations that qualify. Two other routes exist. For Claude Opus 5.6, an organization can check whether it can become eligible under Legacy ZDR, the legacy zero data retention arrangement. It can also move to a model with no retention requirement, for example Claude Opus 5.5.